A team that wants a long Slack thread turned into a doc, or a request channel triaged, does not have to wait for outside tools to be connected. The same goes for getting caught up on a channel or thread and for following a project through its channel history. These four jobs need only what is already in Slack, and Claude Tag handles them with zero connectors added.